The setup step of a trial forecast run can be replaced by a single file among the user's inputs. That happens when the top level of the `uploads/` folder contains a file named `project.json`. Because this is one way that supplied content changes how a run proceeds, the README of Anthropic's clinical-trial-forecast skill (anthropics/life-sciences on GitHub) lists it alongside the caution that text in source files can steer the skill's agents and the advice to use trusted sources.